An engineering operations analyst is puzzled. After an app update, developers run out of their allowance sooner, although the conversations on screen look no longer than before.

In Claude Desktop on 3P, `inferenceMaxTokensPerWindow` sets a token budget that is shared across chats, tasks and Code sessions. Newer versions count more kinds of Code session usage toward it:

- Claude Desktop 5.1231.0 or later counts tokens from subagents and from conversation compaction.
- Claude Desktop 6.6395.0 or later also counts tokens from Claude Code's built-in safety check in **Auto mode**, and from responses that users stop partway.

On these versions, a developer who interrupts a long answer still spends the tokens from it, and work done by subagents draws on the same budget. The analyst should check the installed version and size the budget with these categories included.